Drivers at a snow-plough contractor complain that the dispatch assistant asks about the same locked gates and steep driveways after every storm. The company's systems live on AWS, and the developer wonders whether fixing the forgetfulness would tie him to one particular way of reaching Claude there.

It would not. Claude's memory tool, which stores and retrieves information across conversations in a directory of files, works over three AWS routes: Amazon Bedrock, Amazon Bedrock (bedrock-runtime) and Claude Platform on AWS. On all three it is Available through the Messages API with all models.

He includes the `memory` tool in Messages API requests on whichever route the company prefers. Claude then requests operations on paths under `/memories`, and his application executes them on storage it controls and returns each outcome in a `tool_result` block.